**Support conversation: a proxy, a setting, and a check that won't start**

An operator runs a self-hosted Claude Managed Agents server on Docker Compose behind two proxies and wants risk detection, the feature that checks agent sessions and flags risky ones.

**Operator:** The console has no risk detection at all. Where do I look?

**Engineer:** Confirm that your release includes the feature, and upgrade if it doesn't. Then look for `risk_detection.serve` set to `false` in the settings file. Remove it and apply the change. On Compose, also check `.env`. If it sets `CMA_RISK_DETECTION__SERVE`, delete the line and follow the Docker Compose restart step.

**Operator:** The release is fine, and neither setting is there.

**Engineer:** Check both proxies. Every proxy has to pass `/cma-server/console/features`, and the caller's `Authorization` header has to travel with the request.

**Operator:** The inner proxy dropped that header. Now the page loads, but it says "Last check couldn't start".

**Engineer:** That message means the server's setup stopped the check, and the server log states the reason. One example is `inference.provider` set to `gateway`.

**Operator:** Would I always see that wording for a setup problem?

**Engineer:** No. If an earlier check had completed, the page would show **Failed** instead. Read the tooltip on that label. When it says the server's setup stopped the check, go to the server log for the reason. **Failed** has other causes too, since a check also fails when the server shuts down while the check is running.